A developer moving an old ticketing bot to a newer Claude model keeps the prompt and settings untouched, then sees rejected requests, odd refund decisions and needlessly long reasoning. Anthropic describes three anti-patterns for frontier Claude models that fit these symptoms. Stale examples are few-shot examples tuned to an older model's failure modes; they can teach a frontier model to imitate long reasoning chains on requests that don't need them. Contradictory rules, such as "always refund within policy" versus "never issue refunds without escalation", can be followed more literally because frontier models are better at instruction following, resulting in degraded performance. Dated configuration means settings written for an older Claude generation, such as manual thinking budgets, which Claude Platform can reject after the upgrade. In Anthropic's customer support test, contradictory refund rules led Opus 5.5 to withhold four refunds it owed.